A team cuts its prompt size, pulls a fresh report, and cannot tell whether its project's Claude API spend fell. A common cause is a key that other projects also use, which blends their traffic into one figure. Unfiltered totals also include colleagues' Console and Claude Code use. The sanity check is whether the reported models match the code and the volume is of a plausible magnitude, since the Usage and Cost Analytics API reports on the entire organization.